To tell consultations apart from other threads in a Claude Managed Agents (beta) session, and to learn which model gave the guidance, read each listed thread's `agent` value. A `type` of `"advisor"` marks a consultation, and the `model` beside it is the model configured on the agent, in the shape `{"type": "advisor", "model": ...}`. In a tree view these entries hang under the primary thread, since `parent_thread_id` points there. They are called advisor threads. Amazon Bedrock doesn't provide advisor models.